A chart that is already published on a website needs no file read and no base64 encoding in your C# code before it goes into a Claude API request. The link is enough. In the C# SDK, the link is placed in a `UrlImageSource`, one of the three image source types, and an `ImageBlockParam` carries it in the message.

```csharp
new UserMessageParam
{
    Content = new List<ContentBlockParam>
    {
        new ImageBlockParam { Source = new UrlImageSource { Url = "https://example.com/chart.jpg" } },
        new TextBlockParam { Text = "Summarize the trend in this chart." },
    },
}
```